When several kinds of formatting guidance could apply to a comparable company spreadsheet, Claude is given a fixed order for choosing among them: (1) what the user explicitly asked for, (2) the formatting of any template file that was uploaded, (3) a company or team style guide, and (4) built-in defaults, which are used only when nothing else has been provided. An uploaded template therefore outranks a team style guide, and a stated user preference outranks both. The ranking comes from the comps-analysis skill in the anthropics/financial-services repository on GitHub.